**Q: More detail in a prompt is always better, right? I plan to put the full evaluation criteria for all six of my options into one Claude request.**

That belief leads into a known pitfall. When one prompt holds detailed criteria for many options, Claude might get distracted trying to consider all the pros and cons of each option at once. Take an app choosing among metal, polymer, ceramic, composite, elastomer, and wood: stacking the criteria for every material makes an enormous prompt with several complex analyses competing inside it. Keep the detail but divide it using a parallelization workflow, in which each option gets its own specialized request, the requests run simultaneously, and a final request compares the results.